Where can an agent's tool calls be allowed, denied or held for approval by policy? Four platforms support it, all in beta and all for every model. Three of them share one availability entry: Claude Platform on AWS, Claude Models on Google Cloud (Anthropic managed) and the Claude API. The fourth, Amazon Bedrock, comes with a caveat about omitted settings, because it assigns `auto` to any agent toolset or MCP toolset sent with no policy and falls back to `always_ask` where `auto` isn't available. The feature in question is Claude Managed Agents permission policies.